**Which Xero connector calls tell you a company's currency and when its financial year ends?**

Two calls cover it. In the Xero connector, `get_organisation_info` returns the organisation's base currency and its country, while `get_organisation_financial_year` returns the financial year end. Both names appear in the Xero reconciliation reference of the month-end-prep skill, part of Anthropic's Small Business plugin. That reference attaches a warning to all of its tool names: they come from the Xero connector's published surface, and each one should be confirmed against the connected server before the first live close.